User profiles on Claude Platform represent a vendor's customers (end customers), and each end customer applying to Anthropic for zero data retention (ZDR) gets one of its own. The profile's access type must be `application`, the default. The parameter's spelling depends on the SDK or tool:

| Where | Spelling |
|---|---|
| General form | `access_type` |
| Java, PHP | `accessType` |
| C#, Go | `AccessType` |
| CLI | `--access-type` |

After creating the profile, the vendor attributes every request for that end customer with the user profile's ID.